Files and Skills endpoints sit outside the per-organization RPM (requests per minute) table of Claude Managed Agents (beta). The Claude API applies its standard tier-based rate limits to them. The figures of 300 and 600 RPM for Agents, Sessions and Vaults, and 60 RPM for Environments, therefore say nothing about how fast an application can call the Files API or the Skills API. Both of those APIs are out of beta and need no beta header.